**Rotate token** is a button on the detail page of an MCP tunnel in the Claude Console. It invalidates the current tunnel token, the secret your tunnel stack dials in with, and issues a new one. Any cloudflared connections that are already established are not severed by the rotation. This allows a three-step sequence: rotate, redeploy the stack with the new value, and let the old connections drain. The button belongs to MCP tunnels on Claude Platform, currently in research preview.